Description, in Claude Academy's AI Fluency for Educators course, is the part of the 4D framework (Delegation, Description, Discernment, Diligence) that combines two inputs when an educator creates teaching materials. One is the course context already established with the AI in earlier work. The other is the set of specific requirements for the material at hand. The course gives a reason for reusing context: established context makes each new workflow better than starting fresh.